**Do I feed `cma-server-admin` my current environment key to get a new one? That's what I figured for self-hosted Claude Managed Agents.**

The admin CLI takes the server API key, not an environment key. Keep the server API key in `ANTHROPIC_API_KEY` and pipe it in with `-key-file -`:

```bash
echo "$ANTHROPIC_API_KEY" | ./cma-server-admin mint-key \
  -base-url http://127.0.0.1:8400 -env env_01595EKxaaTTGwwY3kyXdtbs -key-file -
```

Replace the `-env` value with your environment's ID. The address `http://127.0.0.1:8400` needs the port-forward to the server running in another terminal. `mint-key` prints the new environment key, and it writes the key's ID and expiry to standard error. Your workers then use the new key as `ANTHROPIC_ENVIRONMENT_KEY`. The CLI itself is at the top of the release archive.